Developers building agents with Claude can send OpenTelemetry traces, the full records of individual requests, to partner platforms that describe themselves in terms of agents. For agent engineering, the partner is LangSmith. For active observability of agents, the partner is Braintrust. Either can receive traces from the Claude API and the Anthropic SDK, since a destination qualifies by accepting OTLP, the OpenTelemetry Protocol.